**Running a workflow that already exists (TypeScript Agent SDK)**

The `Workflow` tool (Agent SDK v0.3.149 or newer) can launch a subagent-orchestrating script without receiving it inline. A built-in workflow, or one stored under `.claude/workflows/`, is chosen with the `name` field:

```typescript
const input: WorkflowInput = { name: "my-saved-workflow" };
```

A script file located on disk, such as one whose path an earlier run returned, is chosen with `scriptPath`, which wins over `script` and `name` if they appear together. That route depends on the `Read` tool: in a session without `Read`, Claude Code returns an error for `scriptPath`.